Claude for Outlook moved from public beta to general availability without asking anything of the people already using it. Anthropic's Claude changelog tells existing users of this inbox and calendar add-in that they don't need to do anything. Three things work as they did in beta: installs, permissions and Microsoft admin consent.